A meeting-notes product shortens long conversations by swapping each message's content for a trimmed list of blocks. The TypeScript function accepts any message, and it stops compiling after the upgrade to `@anthropic-ai/sdk` v1.

`MessageParam` in v1 is a union of user, assistant and system types, and the system type's `content` is limited to a string or text blocks (plus `tool_addition` and `tool_removal` blocks in `beta`). Code that handles any role must therefore test `role` before replacing or adding blocks:

```typescript
// Before
const copy: Anthropic.MessageParam = { ...message, content: blocks };

// After
const copy: Anthropic.MessageParam =
  message.role === "system" ? message : { ...message, content: blocks };
```

A `role` check is also needed before reading `clear_at` or `output_config`, which in `beta` exist only on the system type.